**Q: We've had the team planning with Claude Code before implementing for a while now, and my director wants numbers. What would show whether it's working?**

Anthropic's AI-native SDLC playbook (August 21, 2026) proposes four measures for its plan mode play, in which an engineer approves a written plan, commits it as plan.md, and then lets Claude implement.

The two leading indicators are the share of changes that merge from the first implementation pass and the time from plan approval to merged pull request (PR), with the required data held in PR metadata.

The two lagging indicators are rework cycles per change, again taken from PR metadata, and how often the merged diff still matches the committed plan.md.